A public library has shared Windows computers in its back office, where several staff members sign in with standard accounts. The technician, Hana, installed Claude while signed in as herself, and her colleagues can't find the app when they log on.

The Claude Desktop for Windows MSIX is packaged as a per-user application. The command Hana ran registers it for the current user only:

```powershell
Add-AppxPackage -Path "Claude.msix"
```

For a computer that many people share, she should provision the package, which means staging it machine-wide:

```powershell
Add-AppxProvisionedPackage -Online -PackagePath "Claude.msix" -SkipLicense -Regions "all"
```

After provisioning, Claude Desktop is available to every user on the device, including standard users without admin rights. `Add-AppxPackage` remains the command for a single-user install, and `Add-AppxProvisionedPackage` is the one for all users.